The audit guide of the eval-audit-and-sweep skill, in Anthropic's `anthropics/cwc-workshops` repository, includes a check called "Reference solution exists." Claude looks at whether each eval task ships with at least one worked solution or gold answer (the expected correct answer) that actually passes the grader, and spot-checks this by running the reference solution through the grader. A task with no known passing answer may be unsolvable as posed.